Permissions in a newsletter-publishing tool are keyed on an agent's friendly label: anything called "Editor bot" may send campaigns. For every other action, the token endpoint only confirms that the customer's issuer is known.

Neither approach suits workload authorization grants from Claude Managed Agents (beta, by request), the JWTs that Anthropic exchanges for MCP access tokens. The friendly label is the `nickname` claim, and it must not be used for authorization. An agent's identity is the combination of `iss`, the customer's issuer URL, and `sub`, the agent's identifier.

Checking only the issuer lets every agent in the customer's organization get access. The authorization server should apply the customer's policy to the specific caller, and that policy can narrow access by the `workspace` or `agent_id` claim. The publisher can then allow sending for one agent ID.